**Q: Our AWS spend comes out of credits and we have a hard monthly cap. Does the AWS Startups Solution Architecture plugin have anything for teams like ours when we change our Terraform?**

The skill aimed at that situation is cost-regression-check. According to the plugin's Claude marketplace listing, it is meant for a company that pays its AWS bill from a fixed monthly ceiling, one that is often funded by credits. Its subject is a pull request or another infrastructure-as-code change, meaning an edit to the code that defines your AWS resources, and Terraform is named among the examples. Credits are described as a common way the ceiling is funded, while the fixed monthly ceiling is the condition itself.